Two designers are laying out their schedule for an upcoming coding contest and have set aside the final hour to record a short clip of their project. Rene Hangstrup Møller, who won Most Creative Use of Opus 4.7 at the Built with Opus 4.7 Claude Code hackathon with Virtual Puppet Theater, advises builders to plan real time for the demo video. "It takes way longer than you think to produce a 3-minute video," he says. He ran up against the deadline while creating and editing his own video with Claude and Hyperframes. Many people in the hackathon Discord had warned about this, he notes, "and they were right." His fix is specific: "Next time, I'd reserve that entire last day just for producing the demo."